`kubectl rollout restart` and `docker compose restart` reconnect self-hosted Claude Managed Agents servers after PgBouncer changes from transaction mode to session mode, a step before upgrading to 0.20.0. Run one right after the change if you reloaded PgBouncer or your provider manages it.

On Kubernetes:

```bash
kubectl -n cma-server rollout restart deployment -l anthropic.com/role=server
```

On Docker Compose, from the running stack's directory:

```bash
docker compose restart cma-server
```

The Compose service is `cma-onprem` on 0.15.0 or earlier, so substitute that name there.